An agent in Claude Managed Agents (beta) does not begin from an empty machine when its session starts in a `type: cloud` environment. Common language runtimes are already present, along with databases and command-line tools, without the developer listing them in the environment's `packages` field. This preinstalled software is part of the cloud sandbox, the fresh Linux container created for each session.